**Can a coworker without a login to our data source still see results in my dashboard?**

Yes, if "Live sharing" (under "Data") is on and works for your organization. It allows an editor to let viewers in the organization run a Data artifact's queries using the editor's connector access. Those viewers see the results without having their own access to the data source. A Data artifact is one of Anthropic's built-in Data type, such as a dashboard.

The Compliance API reports the setting as the boolean `claude_data_live_sharing_enabled` at GET `/v1/compliance/organizations/{organization_id}/settings`. A true value is not a guarantee, because Access Transparency or organization-wide zero data retention might block the feature anyway.